**I'm reviewing a pull request that adds Claude prompt cache pre-warming. What has to line up between the warm-up call and production calls?**

Check two things in the `max_tokens: 0` warm-up request.

1. **Breakpoint position.** The `cache_control` marker belongs on the last block that the follow-up request also contains, typically the system prompt or tool definitions. It doesn't belong on the placeholder user message.
2. **Thinking and effort.** The thinking configuration and `output_config.effort` should equal what production sends. The Claude API renders those values into the prompt, so a warm-up with different settings can write an entry that real traffic never hits.

Note one limit on the second point: a `max_tokens: 0` Messages API request that turns on extended thinking (`thinking.type: "enabled"`) is rejected with an `invalid_request_error`.